**Q: In my own loop I trim Claude's responses to just the text before saving them, and I answer every tool block. Should I do the same in the Claude Cookbook latency multi-agent loop?**

No on both counts. In the Messages API agent loop of the Python recipe "Multi-agent teams under latency pressure and budgets", the response content, which can include thinking, goes into the conversation history exactly as returned, with nothing trimmed. A `tool_result` is needed only for client-side `tool_use` blocks, the calls that your harness code executes itself. For each of those, the recipe's `call_tool` function returns a block in this shape, where `block` is the tool call and `out` is its output:

```python
return {"type": "tool_result", "tool_use_id": block.id, "content": out}
```